**Q: We switched on a Claude Tag bundle for one Slack channel. Only people with Claude accounts can trigger it, right?**

No, not by default. A bundle, the named set of connectors and allowed domains that you create in Claude Tag, reaches Claude Tag sessions in whichever Slack scope it applies to: Slack, a workspace, or a channel. With the default settings, Slack users there can ask Claude to use the bundle without having a Claude account. If that audience is too wide, you can restrict who can use Claude in Slack. Check this before you attach credentials for internal services through the self-hosted Agent Proxy (public beta), since sessions can use whatever a saved credential can reach.